`{"type": "file", "file_id": rubric.id}` is the rubric form that points a Claude Managed Agents (beta) outcome, a graded goal, at an uploaded file. In this Python SDK example, `rubric` is the Markdown file of criteria uploaded with `client.files.upload(...)`, `session` is an existing session, and the loop is capped at five iterations.

```python
client.beta.sessions.events.send(
    session_id=session.id,
    events=[{
        "type": "user.define_outcome",
        "description": "Build a DCF model for Costco in .xlsx",
        "rubric": {"type": "file", "file_id": rubric.id},
        "max_iterations": 5,
    }],
)
```